Dana has a client review on Thursday and wants one document that gathers what she needs before she walks in. Her firm uses Claude for Financial Advisors, Anthropic's plugin for Claude Cowork, published in the GitHub repository anthropics/claude-for-financial-advisors. Its `/pre-meeting` skill builds a client review prep doc by filling in the template at `skills/pre-meeting/templates/pre-meeting-template.md`.

The document is titled "[Client Household Name] — [Timeframe] Review Prep", with a line below for the meeting details, the date prepared and the advisor's name. An Executive Summary and a Data Note come first. Numbered parts follow, beginning with 1. Client Snapshot, 2. Relationship Signals, 3. Since We Last Met and 4. Portfolio Review. Dana can read the summary for the headline, check the Data Note to see which systems were read, and then go into the detail.